The Complete Wrapper Checklist in the UI Integration Guide for Zoom Video SDK Windows, part of the partner-built Zoom plugin, assigns a tool to each kind of traffic between managed (.NET) and native C++ code. It covers callbacks, strings and arrays, and it asks that callback threads and event threading requirements be documented.

```
[ ] Callbacks: gcroot<T^> in native handler classes
[ ] Strings: marshal_as<std::wstring> or gcnew String()
[ ] Arrays: pin_ptr for managed→native, Marshal::Copy for native→managed
[ ] Threading: Document which thread callbacks fire on
[ ] Events: C# events for callbacks, document threading requirements
```